**Start new tasks in "Automatically approve" mode** is a Claude Cowork organization setting in **Organization settings > Capabilities** on Team and Enterprise plans. It controls whether new chats and tasks can begin in "Automatically approve" mode. The setting is on except in two cases: the organization turns it off, or the related setting **Allow "Automatically approve" mode** is off. It takes effect as "Automatically approve" rolls out as the default on Team plans.